**Can the Claude cost report separate cache writes, cache reads, regular input and output?**

It can, through the `token_type` field in results from the Claude API's legacy `GET /v1/organizations/cost_report` endpoint. The field has five possible values:

- `"cache_creation.ephemeral_1h_input_tokens"`
- `"cache_creation.ephemeral_5m_input_tokens"`
- `"cache_read_input_tokens"`
- `"output_tokens"`
- `"uncached_input_tokens"`

Cache creation is split across the first two values, so add them together if you want one figure for it.

You only see these values for token costs, and only when the request includes `description` in `group_by[]`. Without that grouping, or for a non-token cost item, `token_type` is `null`.